The `Authorization: Bearer {TOKEN}` header is where a request to Claude in Microsoft Foundry carries a Microsoft Entra ID access token. Two steps come before that header is useful: Entra ID authentication has to be enabled for the Foundry resource, and a token has to be obtained from Entra ID. Authenticating this way puts access under Azure role-based access control (RBAC) and ties it to your organization's identity management. Requests go to endpoints of the form `https://{resource}.services.ai.azure.com/anthropic/v1/*`, the same format that API key authentication uses.